**Q: Can I bump effort for one hard step in a long Claude conversation without paying to re-cache everything?**

Yes, with per-message effort, which changes the effort level inside a message and keeps the prompt cache. Changing the top-level `effort` setting on the request invalidates the cache instead, so cached content is written again.

Anthropic compared the two on the Messages API with Claude Fable 5.1, Claude Opus 5.5, and Claude Sonnet 5.5, on a cached conversation of about 100,000 tokens. The top-level change cost 20 to 40 times as much as the in-message change: up to $1.02 USD against up to $0.026 USD. Per-message effort is in beta, so confirm that your model supports it first.